A JSON error can reach application code even when a request to Claude Opus 5.6 uses structured outputs, the feature that has a response follow a schema. Python and TypeScript developers should therefore put error handling around the SDK call that parses the response, so that a parse failure gets caught. The method that can raise the error in both languages is `client.messages.parse()`.